Adding `skills` to a `/v1/messages` request brings in a feature with its own data handling terms, and calls to `/v1/skills` carry those terms too. The Skill data involved is kept under Anthropic's standard retention policy. Zero data retention, abbreviated ZDR, is not available for it, and HIPAA eligibility is absent as well. These terms describe Agent Skills on Claude Platform, the feature that packages reusable instructions and resources for Claude.